Priya has just put a login requirement in front of her team's recipe-database tools, served over HTTP on port 3000. Before she sets up any client, she wants to know whether a stranger who knocks gets told where to sign in.

Her server is an MCP server protected by OAuth 2.1, and its discovery step can be checked with two requests that need no token:

```bash
curl -i -X POST http://localhost:3000/mcp
curl http://localhost:3000/.well-known/oauth-protected-resource/mcp
```

The first request should come back as a `401` with a `WWW-Authenticate` header. The second should print the Protected Resource Metadata (PRM) document, which contains the MCP server's URL and its issuer, the authorization server that issues tokens for it. With both answers correct, Priya can move on to the full login flow.